Shoppers on a furniture site often change a filter before Claude's product comparison finishes, so the backend cancels the old call. The team's failure dashboard then spikes, although the Claude API is answering normally.

Those entries are the team's own cancellations. In the Anthropic TypeScript SDK (`@anthropic-ai/sdk`), aborting a request through the `signal` request option, which takes an `AbortSignal`, throws `APIUserAbortError`. Calling `abort()` on a stream from `client.messages.stream()` throws the same class. No connection broke and no error response arrived, but a check for `APIError` still matches it. A handler that counts every `APIError` as an outage therefore counts cancellations too, and testing for `APIUserAbortError` first keeps them separate.

```typescript
const controller = new AbortController();
const pending = client.messages.create(
  {
    max_tokens: 1024,
    messages: [{ role: "user", content: "Compare these two sofas" }],
    model: "claude-opus-5-6"
  },
  { signal: controller.signal }
);
controller.abort(); // pending rejects with APIUserAbortError
```